**Consent for `sshConfigs`**

`sshConfigs`, the Claude Desktop on 3P (third-party) key that offers SSH connections in Code's environment menu, is marked as requiring consent. A value that a bootstrap server delivers applies only after the user approves it, unless machine-scoped device management set that server's address. The `trustBootstrapDelivery` key overrides that default. A value set in an MDM profile, the local configuration file or the Enterprise Admin Console needs no approval.